**How to close out a finished project in Claude Managed Agents**

Suppose a research project has ended and left behind sessions, reports that the agent wrote, uploaded input files, a memory store, and a vault. In Claude Managed Agents (beta, header `managed-agents-2026-04-01`), the order of the steps matters, because deleting a session removes things that earlier steps need.

1. **Run the offline review, if you use one.** This optional job is yours to run and is separate from the sessions. It has Claude read a session's written events, which in long sessions are too many for a person, and it flags behavior beyond what you granted the agent. The security review recipe in the Claude Cookbook has a prompt, setup steps, and working code.
2. **Choose between archiving and deleting.** An archived session keeps its history. History lasts until the session is deleted.
3. **Export the events.** For each session that you will delete, use the events API to copy the events that you want into your own logs.
4. **Download the reports.** Files that a session produces are deleted along with it.
5. **Delete the sessions.** Any session that is still `running` cannot be deleted.
6. **Remove the leftovers.** The uploaded files, the memory store, and the vault survive session deletion, so delete them separately.
7. **Account for the sandbox.** Sandbox state is kept for 30 days after the sandbox's creation. If the project used a self-hosted sandbox, decide whether to retain or delete the copies of tool inputs and outputs on your own infrastructure, since those are under your control.